# Style guide: naming and placing resource files

Filenames and folders carry meaning for `ant apply`, the `ant` CLI command (2.18.0 or later) that syncs Claude Managed Agents resources from a repository. When it is handed a directory, it picks out resources by content, location and name, so our conventions follow its rules.

**1. Lead with the kind.** A filename is recognized when it is, or starts with, `agent`, `environment`, `memory_store` or `deployment`. Write `environment_staging.yaml`. The name `staging-environment.yaml` does not match.

**2. Or use a kind folder.** A file sitting directly in `agents/`, `environments/`, `memory_stores/`, `vaults/` or `deployments/` is recognized by location. A top-level `type:` key also marks a file as a resource.

**3. Label stray vaults.** No filename makes a vault. Outside `vaults/`, the file needs `type: vault`.

**4. Treat skills as directories.** Any directory holding a `SKILL.md` is picked up.

**5. Group by agent when that reads better.** One directory per agent is an accepted alternative to one folder per kind:

```
agents/triage/agent.md
agents/triage/environment.yaml
agents/triage/vault.yaml              # contains type: vault
agents/triage/deployment-hourly.yaml
```

Here a file named for its kind alone, like `agent.md` or `environment.yaml`, takes the directory's name.

**6. Remember that other tools use these names.** Conda has `environment.yml`, Kubernetes projects have `deployments/`, and Claude Code plugins overlap too. A walk of `.` or any directory goes to every depth and applies each look-alike, including files in a cloned repository that nobody has opened. For everyday work, name the files you wrote:

```sh
ant apply agents/triage/agent.md agents/triage/environment.yaml
```

Pass a directory only when the whole tree is really wanted.